**Three questions to settle before caching a prompt in Rust**

Prompt caching lets a Claude API request read part of its input from a cache. In the Rust SDK (the `anthropic` crate, in beta), setting it up comes down to three decisions. The example is a support bot whose system prompt is a long product manual.

**1. Do you want to choose the block, or let the request cover it?**

| Choice | Where `cache_control` is called | Effect |
|---|---|---|
| Named block | On a block param such as `TextBlockParam` | Puts a breakpoint on that block |
| Whole request | On `params` | Caches up to the last cacheable block |

The manual is one identifiable block, so the bot can mark it directly and pass it to `system` inside an array:

```rust
use anthropic::types::messages::{CacheControl, TextBlockParam};

let system = TextBlockParam::new(long_system_prompt).cache_control(CacheControl::ephemeral());
let message = client.messages().create(params.system([system])).await?;
```

A program with no particular block in mind writes `params.cache_control(CacheControl::ephemeral())` and marks nothing else.

**2. Do you need a one-hour lifetime?**

The time to live (TTL) of the entry is part of the cache control value. To get one hour, start from `CacheControlEphemeral::new()`, chain the TTL, and pass the result: `CacheControlEphemeral::new().ttl(CacheControlEphemeralTtl::OneHour)`.

**3. How will you confirm that it works?**

Each response reports its cache reads in the usage data, under `cache_read_input_tokens`:

```rust
println!("Read from cache: {:?}", message.usage.cache_read_input_tokens);
```

The same field applies whichever placement was picked in the first question.